**`tags.claude_apps[...]` and `tags[claude_apps][...]`**

`tags.claude_apps[cost_code]` and `tags[claude_apps][cost_code][]` are the group-by and filter forms that include chat and session tags on the usage and cost endpoints of Claude Platform's Usage and Cost Analytics API (beta header `analytics-usage-cost-2026-08-24`). They are the project tag forms with `claude_apps` in place of `claude_project`:

```
group_by[]=tags.claude_apps[cost_code]
tags[claude_apps][cost_code][]=CC-4410
```

The filter places its key and value in the URL, where request logs can capture them. Grouping keeps the value out of the URL, although the key is still there.